**Sign-in has to pass a device check in Entra**

Farida administers Microsoft Entra ID for a furniture manufacturer whose tenant already has a Conditional Access policy that checks the device. Employees use Windows, macOS and a few Linux workstations, and she wants their gateway login to pass that policy.

In Claude Desktop on third-party (3P), setting `inferenceGatewayOidcAuthFlow` to `broker` runs sign-in through the operating system's Entra broker: Web Account Manager on Windows or Company Portal on macOS. It can satisfy Conditional Access device and token-protection policies. It needs Microsoft Entra ID, with the `issuer` in `inferenceGatewayOidc` set to:

```
https://login.microsoftonline.com/{tenant-id}/v2.0
```

The broker does not work on Linux, so it doesn't cover those workstations. Both keys are deprecated in favor of `inferenceIdpAuthFlow` and `inferenceIdpOidc`, for fleets whose desktops all read them. The originals keep working, with no end date set.